**Q: I never know when to give up on a lead. At what point does the outreach-composer skill in Anthropic's Small Business plugin call it quits on someone?**

It stops entirely in four cases, and most of them come with a follow-on action. If the person replied, the skill stops and hands the conversation to the business owner. If they asked to be removed, it stops permanently and records the request. If the email hard-bounced, it stops and marks the contact bad so that no other skill retries it. Finally, after four touches (messages) with no engagement, it stops, on the reasoning that a fifth does not convert and only annoys the recipient.